**Q: I arrowed down to a row in Claude Design's layer list, hit Delete, and the wrong thing disappeared. Isn't the row I'm on the selected one?**

Not necessarily. In the properties panel's list of layers, Delete, Backspace, and Cmd+X (Ctrl+X on Windows) apply to whatever is selected on the canvas, and that might be something other than the row you moved to. Press Return on the row first. Cmd+Z (Ctrl+Z) undoes the deletion.

The list's keys work like this:

- Up and Down move between rows.
- Right expands a row, then moves inside it.
- Left collapses the row, then moves out.
- Return or Space selects that layer on the canvas.
- Return again on a text layer edits it.

On Windows, Return is the Enter key.